**The first-party Anthropic API on AWS infrastructure**

Teams that want inference on AWS while keeping first-party model IDs have an option besides Amazon Bedrock. It accepts `anthropic-beta` headers exactly as the client sends them and answers `count_tokens` calls, so a Claude apps gateway applies none of its Bedrock-specific translation to that traffic. The host follows the pattern `aws-external-anthropic.<region>.api.aws`, and the service behind it is Claude Platform on AWS.